**MCP Apps: questions and answers**

*What is MCP Apps?*
It is an extension to the Model Context Protocol (MCP), which is the open standard for connecting tools to AI applications. It lets an MCP server deliver an interactive connector, meaning a tool with a rich user interface that appears inside an AI product.

*Does it work only in Claude?*
No. Anthropic stated that any MCP server can deliver these connectors within any supporting AI product, "not just Claude."

*Why did Anthropic extend MCP?*
By Anthropic's account, it open sourced MCP so the ecosystem would have a universal way to connect tools to AI. The company presented MCP Apps as a further extension that lets developers build interactive UI on top of MCP, wherever their users are.

*Where was the extension itself announced?*
Anthropic pointed readers to an announcement titled "MCP Apps - The First Official MCP Extension."

*Which tools did Anthropic name for Claude?*
Its January 26, 2026 announcement listed nine that could be used directly in Claude: Amplitude, Asana, Box, Canva, Clay, Figma, Hex, monday.com and Slack (from Salesforce).

*How does a Claude user try one?*
The user visits claude.ai/directory, finds the "featured" section and connects to the apps shown there.